**Reporting only the last outcome isn't accepted**

After `navigate` and `read_page` run in the same turn, it may seem enough to send back the page contents and omit the navigation outcome. The Claude API rejects that next request, since every call from the browser use tool has to be answered. Build a single `user` message with two replies, one per call. Each reply is a `tool_result` block whose `tool_use_id` equals the `id` of its `tool_use` block and whose `toolset_name` repeats that block's value, `"browser"`.